**Making and listing organization invites in TypeScript**

An organization's invites live at `/v1/organizations/invites`. Sending a GET there produces a page of them typed as `BetaOrganizationInvitesPage`, and sending a POST there makes a new one typed as `BetaOrganizationInvite`. The Anthropic TypeScript SDK wraps both requests in its beta organization API, under `client.beta.organization.invites`, where `list` performs the GET and `create` performs the POST.

```ts
// client: SDK client; params: request parameters
client.beta.organization.invites.list({ ...params });   // GET /v1/organizations/invites
client.beta.organization.invites.create({ ...params }); // POST /v1/organizations/invites
```